On the tenth of the month, a gym owner asks how this month's revenue compares with last month's. A naive table would set ten days of income against a whole month, and he might conclude that his business had fallen apart.

The report-builder skill in Anthropic's Small Business plugin makes period boundaries one of the checks that Claude runs after computing the metrics and before showing any results. The reason is that a partial current month compared against a full prior month "always looks like a collapse." Two fixes are allowed. Claude can compare like-for-like, so that both windows cover equivalent spans, or it can label the partial period explicitly. Either way, the gym owner can tell whether a drop is real or only reflects an unfinished month.